**Thinking after a strict tool call fails to match**

Thinking blocks, which hold Claude's thinking in a Claude API response, can be affected by strict tool use (`strict: true` on a tool definition). Once a strict call misses its schema or names a client tool that the request doesn't include, two things are possible for the remainder of that request. Thinking that is never returned can still be counted toward the output token limit. The response may also contain no further thinking blocks.